**I'm mapping the Claude Compliance API's artifact metadata response into a database table. Which fields come back?**

The object is called `ArtifactRetrieveResponse`, and it is what `GET /v1/compliance/apps/artifacts/{artifact_version_id}` returns. It has eight fields: `id`, `artifact_type`, `claude_chat_id`, `created_at`, `md5`, `size_bytes`, `title` and `version_id`.

Together these describe one artifact version: its identifiers, its type and title, the chat it belongs to, when it was created, and the hash and size of its content. The object holds metadata only, so none of the eight fields contains the artifact body. That has to be fetched from the sibling `/content` endpoint.